Zero matches, says the audit script at a drone survey company: no team setup holds the retired flight-log add-on. Yet a pilot in one Slack channel reports that Claude keeps loading it.

The script lists Claude Tag Bundles, the objects that give Claude tools in Slack, and reads each one's plugins through the Claude Tag API (beta, Claude Enterprise only). That sweep can miss other places where a plugin is attached. Among them are all of Slack, a Slack workspace, and a Slack channel where an admin or a member added the plugin.

Those attachments are removed in claude.ai, so the developer or an admin goes there and takes the flight-log plugin off each such place, beginning with the pilot's channel. If it lingers afterward, the pilot may be in a session that was already running, which might keep the plugin.